**Status codes returned by `ingestWebhook`**

`ingestWebhook`, an example in the partner-built Zoom plugin (anthropics/knowledge-work-plugins), returns 401 `invalid_signature` when a webhook fails verification. A verified event is first written durably to `zoom.webhook.raw` and only then acknowledged with 200. A failed queue write yields 503 `queue_unavailable`, since a non-200 response makes Zoom retry, giving at-least-once delivery.

```ts
if (!verifyWebhook(raw, ts, sig, secret)) return res.status(401).send('invalid_signature');

try {
  // durable write first, then ack
  await queue.publish('zoom.webhook.raw', req.body);
  return res.status(200).send('ok');
} catch {
  // non-200 triggers Zoom retry for at-least-once delivery
  return res.status(503).send('queue_unavailable');
}
```